**Q: Which GA4 and Search Console numbers can the Windsor.ai for Web Analytics plugin report, and how are they broken down?**

According to its Claude marketplace listing, the Windsor.ai for Web Analytics plugin reports five kinds of Google Analytics 4 (GA4) figures: sessions, users, engagement, key events and revenue, split by channel and by landing page. From Google Search Console it reports clicks, impressions, CTR (click-through rate) and position, split by query and by page. The breakdowns differ between the two sources. A question about revenue per channel draws on GA4, while a question about which search query earned the most clicks draws on Search Console.